In a large systems integrator, the team serving banks and the team serving factories keep solving the same AI problems separately. A strategy manager has been asked how a comparable company keeps such teams learning from each other.

Nomura Research Institute (NRI) uses a central group for this, according to Anthropic's case study. NRI applies its generative AI expertise across the securities, banking, distribution and manufacturing sectors. Its AI Center of Excellence (AI-CoE) coordinates knowledge sharing between the industry teams, so that solutions are deployed efficiently while security standards are maintained. The case study says this wide implementation helps address Japan's labor shortage while modernizing operations for major clients. It also credits the organizational approach with establishing NRI as Japan's trusted AI implementation partner, offering both consulting and system integration services.